Organizing a mailbox from Claude involves actions such as marking, archiving, moving or snoozing mail, and the macOS email client Airmail exposes a tool for each of these. The matching names are mark_messages, archive_messages, move_messages and snooze_messages. Copying, trashing and deleting have copy_messages, trash_messages and delete_messages, while add_to_list, empty_folder and refresh_inbox round out the group. All of them belong to the Airmail MCP server in the Claude marketplace.